`anthropic.AnthropicBetaMCPClient2025_11_20` is the typed constant that the Claude Go SDK uses to enable the MCP connector, the beta feature that lets Claude call tools hosted on a remote MCP server from the Messages API. It stands for the beta flag `mcp-client-2025-11-20`. An older constant ending in `2025_04_04` is deprecated.

```go
anthropic.AnthropicBetaMCPClient2025_11_20
```